Mei, a data engineer, tried tidying her Claude Code plugin catalog list in a text editor and broke it. Now installs fail, and she is thinking about reinstalling Claude Code entirely.

The repair is much smaller, because the problem sits in `~/.claude/plugins/known_marketplaces.json`, the registry of plugin marketplaces she has added. First she should try mending it: correct the JSON syntax, or, if the message is `Marketplace configuration file is corrupted`, fix the entries it names as not matching the registry schema.

When the file is beyond repair, she can start over. She either deletes it or makes its entire contents:

```json
{}
```

Then she adds each marketplace back, one command per marketplace:

```bash
claude plugin marketplace add <source>
```

Marketplaces declared in `extraKnownMarketplaces` in her user or managed settings get re-registered the next time she starts Claude Code in a trusted folder.